A property-management platform answers tenants in real time, and a separate queue drafts maintenance summaries every hour. The live answers survive declined Claude API requests because fallback retries them on another model. The hourly summaries sometimes arrive empty, and their responses have `stop_reason` set to `refusal`.

A refusal can come back despite a fallback setup when the request itself skipped the fallback. Three kinds of code can send requests that way: a retry handler, a background worker, or a subagent. The hourly queue is a background worker, which makes it the first place to look.

The developer should list every spot that sends a Claude API request and confirm that each one includes fallback. If the platform relies on the client-side middleware, there is one more check, because it handles only calls to the beta Messages methods.